Marta, a consultant, notices that Claude in her invoicing project cited a decision from her website project. She never opened the website project's settings. The only thing she recalls is allowing access to that project while using Claude Duet.

That approval explains it. In Claude Code Projects (public beta), allowing access to a project in Claude Duet also lets Claude in her other projects access it. The exception is a project whose **Let Claude access this project from elsewhere** setting she turned off herself.

To close the website project to her other projects, she opens it at claude.ai/code or in the desktop app, goes to **Project settings > General**, and turns that setting off. Access between projects, which covers the conversation, threads, files, and instructions, is available on Pro, Max, and Ultra plans.